**Q: Ads Creation & Copy - Automations.app: do I need an ad account? And is Poptin mandatory?**

Neither is needed, going by the plugin's listing in the Claude marketplace. On ad accounts, the listing states: "No ad account required." The plugin creates paid ads and writes ad copy from a website URL, an offer, or a brand kit, and an ad account is not a prerequisite for using it. Poptin appears in the listing as "Optional Poptin lead capture," so Ads Creation & Copy - Automations.app offers lead capture with Poptin as something that you can use or skip.